**OAuth authentication restrictions for Claude Science**

OAuth authentication, the token-based method that the now-closed Claude Science desktop app used with Anthropic's servers, has a restricted audience under that app's legal terms. It is intended exclusively for purchasers of Claude Pro, Max, Team and Enterprise subscription plans, and it is designed to support ordinary use of Claude Science and other native Anthropic applications. Anthropic reserves the right to take measures to enforce these restrictions and may do so without prior notice.